**Where should the Claude Code Remote deny rules live? Some of our runners use Bedrock.**

For a Claude Code self-hosted environment (public beta, Team and Enterprise plans), the rules that turn off tools from Claude Code Remote, Anthropic's built-in MCP server for cloud sessions, have two possible homes. Server-managed settings reach sessions without any change to the runner. The other location is `~/.claude/settings.json` on the runner. Your Bedrock runners need that file: server-managed settings don't reach sessions on a runner that sends model requests to Amazon Bedrock or Google Cloud's Agent Platform. The same exception applies to a runner that serves Claude Tag channel sessions, so put the rules in `~/.claude/settings.json` there as well.